`anthropic.MessageBatchNewParamsRequest` is one entry in the `Requests` slice passed to `client.Messages.Batches.New` in the Go SDK for Claude's Message Batches API. It pairs a `CustomID` with `Params`, whose type is `anthropic.MessageBatchNewParamsRequestParams`. That type shares most fields with `anthropic.MessageNewParams` but is distinct from it.

```go
batch, err := client.Messages.Batches.New(ctx, anthropic.MessageBatchNewParams{
    Requests: []anthropic.MessageBatchNewParamsRequest{
        {
            CustomID: "review-7",
            Params: anthropic.MessageBatchNewParamsRequestParams{
                Model:     "claude-opus-5-6",
                MaxTokens: 16000,
                Messages: []anthropic.MessageParam{
                    anthropic.NewUserMessage(anthropic.NewTextBlock("List three uses of recycled glass")),
                },
            },
        },
    },
})
```